**What Prompt Engineering Is, According to Anthropic**

On November 10, 2025, Anthropic published "Best practices for prompt engineering for 2026" on claude.com. The article collected the prompting practices of the team behind Claude, beginning with simple habits that a reader could adopt immediately and moving up to advanced methods for complex projects.

A prompt is the text that a person sends to a large language model (LLM). Anthropic defines prompt engineering as the craft of structuring instructions to get better outputs from AI models. Four activities fall under that definition: phrasing queries, specifying style, providing context and guiding the model's behavior toward a goal. The article describes the payoff in terms of turns. A poorly structured prompt might require multiple back-and-forth exchanges before the intent is clear, while a well-engineered prompt reaches the result in one shot.

At its most basic level, the article says, the work is just modifying the query passed to the LLM. Often this means adding information ahead of the actual request. The difficulty lies in selection: Anthropic calls knowing which information is the right information to share the secret to an effective prompt.

The article also places prompting within a wider practice, context engineering, which it says has emerged as an increasingly important part of working with LLMs. Prompt engineering is the essential building block of that practice. For Claude 5 generation models, Anthropic says, prompting is converging with context engineering, a shift that it summarizes as "less scaffolding, more curation."